**The generated-artifacts experiment in MCP**

The generated-artifacts experiment is a planned project of the SDK Working Group in the Model Context Protocol (MCP) roadmap updated 2026-11-16. The group would generate a candidate Tier 1 SDK and its companion quickstart examples from the specification, then validate both against the conformance test suite. It would publish its findings with a recommendation for the next cycle, including which layers should be deterministic codegen and which should be model-assisted. The roadmap reflects current thinking, so the experiment may change or be deferred.